**Quoting transcripts on a hillclimb results page: what's allowed?**

*Eval hillclimb for a Claude API app. One test case failed in an interesting way. OK to paste a few lines of it into my custom results page?*

Link to the file instead. Test-split material, meaning the transcripts, artifacts and judge explanations of held-out cases, is never opened, quoted or embedded by the session that proposes changes, and the page points to it by link only. For transcript lines in general the allowance is narrow: quote them on the page only where `change.md`, the round's description of its change, already quotes them. A line that isn't already in `change.md` stays in its file behind a link.